In the review-reputation skill's example report, from Anthropic's small-business plugin, each theme carries a count of signals, meaning pieces of customer feedback such as reviews, tickets and emails. Verbatim quotes back each theme, tagged with origin and date, and reviews also show their star rating, as in "[Google, 1★, Jul 12]". The Okonkwo Mechanical sample lists two negative themes, parts waits (11 signals) and scheduling double-bookings (6 signals), and one positive theme, praise for the techs (9 signals). Having both kinds lets the report show that the rating drop comes from waiting and scheduling.